**User profile IDs versus a platform's own customer IDs**

A user profile ID is the identifier that Anthropic returns when a platform building on Claude creates a profile for an end customer. Requests need this ID. A platform can't currently substitute its own customer IDs for it. The platform stores the returned ID and sends it on each request for that customer. It can add its own ID to the profile as a reference.